A jewelry designer spends money on TikTok ads every month and can't say which ones pay for themselves. She also advertises on a second platform and is wary of software that changes budgets without asking.

The ad-manager skill in the Claude Small Business plugin shows what her ads are earning and wasting, suggests changes, and makes them once she says yes. By default it uses Canva, HubSpot, Intuit QuickBooks, Shopify, Square and TikTok Ads. Other ad platforms are reached through build-connector, another skill in the plugin, which connects Claude to a tool that doesn't have an official connector yet.

With a Pro, Max, Ultra, Team or Enterprise plan, she adds the plugin in Claude on the web or the desktop app and connects TikTok Ads and Shopify. She uses build-connector for the second platform, then types `/` and picks ad-manager.